**Only 20 installation settings come back for my Plugin. How do I get the rest?**

Twenty is the default page size of the Plugins API's List Plugin Installation Settings endpoint for Claude Enterprise organizations. Set the `limit` query parameter to any number from 1 to 100 to change it. For further pages, read `next_page` from the response, which is either a string token or null, and send that token as the `page` query parameter of the next request. The `page` value can be at most 2048 characters long.

```bash
curl "https://api.anthropic.com/v1/organizations/plugins/$PLUGIN_ID/installation_settings?limit=100&page=page_MjAyNi0wOS0xNlQxNDowNTowOVo" \
    -H 'anthropic-version: 2026-10-21' \
    -H "Authorization: Bearer $ANTHROPIC_API_KEY"
```